Aiko, a contractor new to the email agent demo in `anthropics/claude-agent-sdk-demos`, wants her action to show a chart. Asked for three IDs, she typed `'spending_chart'` into all of them because they looked interchangeable.

They aren't. The demo's UI State and Components Specification defines `ComponentInstance`, the object that describes one render of a component, with three string fields that each point at something different:

```typescript
interface ComponentInstance {
  instanceId: string;  // Unique ID for this render
  componentId: string; // Component template ID
  stateId: string;     // Which UI state instance to bind to
}
```

`componentId` is the `id` from the component's template, so `'spending_chart'` belongs there. `stateId` names the persistent UI state instance to bind to, such as `'financial_dashboard'`. `instanceId` is unique to this render, and a value like `` `comp_${Date.now()}` `` serves. Aiko fixes the two mistaken fields in her TypeScript handler.